**Q: Planning infrastructure for a Claude API agent. Do Anthropic's tools mean we host nothing, or do we still need a worker process that runs things?**

It depends on which kind of tool you pick, because Claude Platform has two. Server tools, such as web search and code execution, run on Anthropic's infrastructure, so you don't execute those calls. Client tools, such as bash and the text editor, are split differently: Anthropic defines the schema, and your application handles execution. For those you do need code on your side that carries out each call.

The declaration works the same way for both. Server tools and client tools are entries in the request's `tools` array, next to any user-defined tools you write yourself, so one request can mix all three.